**Getting the stored files of a Plugin version**

The contents of a single Plugin version on the Claude platform can be fetched as a `.zip` archive that matches what was stored. When the Plugin sits in a member's personal plugin marketplace, the download can show up as a record on the Compliance API activity feed. The request is `GET /v1/organizations/plugins/{plugin_id}/versions/{version}/content`, named Download Plugin Version Archive in the beta organization Plugins API.